File downloads in the assistant-ui × Claude Managed Agents quickstart are always tied to a session: the download checks that the file belongs to the session in question, and the project's CLAUDE.md forbids adding a file route that has no session. That check comes on top of a rule for all routes under `app/api/sessions/[id]/`. Before any of them touches the API, the id has to go through `ownedSession()`, defined in `lib/owned-session.ts`.